**Q: My MCP tool runs a slow search and looks frozen while it works. How can it signal how far along it is, and how do I write debug output?**

Both jobs use FastMCP's `Context` object, which a tool receives by declaring a `ctx: Context` parameter. Anthropic's mcp-builder Python guide (anthropics/skills repository) lists `ctx.report_progress(progress, message)` as the method for reporting progress during long operations. Its search example awaits the call before and after the slow step:

```python
await ctx.report_progress(0.25, "Starting search...")
results = await search_api(query)
await ctx.report_progress(0.75, "Formatting results...")
```

For logging, the guide lists three methods: `ctx.log_info(message, data)`, `ctx.log_error()` and `ctx.log_debug()`. The same example logs with a message and a dictionary of data:

```python
await ctx.log_info("Processing query", {"query": query, "timestamp": datetime.now()})
```